**"Active (legacy)" reads like a contradiction to me. What does that status mean for Claude Opus 4.8?**

Both words apply at once. Claude Opus 4.8 is active because it's still available and you can keep calling it (model ID `claude-opus-4-8` on the Claude API). It is legacy because Claude Opus 5.6 is now the current Opus model, and Anthropic suggests that developers consider migrating to it.

Two dates frame the status. Claude Opus 4.8 was released on May 28, 2026, and its retirement will come no sooner than May 28, 2027, exactly one year later. Read that second date as a floor: it is the earliest point at which retirement could happen, not a scheduled shutdown day.